Security posture in the Compliance API launched on November 5, 2026, in beta for Claude Enterprise organizations, with two parts. An endpoint returned an organization's current Security posture results:

```
GET /v1/compliance/organizations/{organization_id}/security_posture
```

Separately, the Activity Feed recorded changes to attestations on the **Security posture** page in claude.ai **Organization settings**.